**Swapping a lead agent's MCP servers at session creation**

A session in Claude Managed Agents (beta) can run its agent with MCP servers other than the ones in the saved definition. The replacement covers the session's agent and any copies of itself that it lists as `{"type": "self"}` in `predefined_agents`, while agents listed by ID are left unchanged. The mechanism for this is agent configuration overrides, supplied at the time the session is created.